A language-tutoring app has a helper function that glues `anthropic.` onto the front of every model name whenever the provider is AWS. The team wrote it for Amazon Bedrock. Now they are adding Claude Platform on AWS, and a developer asks whether the helper should run there too.

It should not. Prefixed model IDs belong to Bedrock, which AWS operates as a partner. Claude Platform on AWS is operated by Anthropic and takes the bare first-party strings, such as `claude-opus-5-6` and `claude-sonnet-5-6`, with no provider prefix. The helper needs to tell the two services apart and leave the name untouched for this one.

In Python, with `AWS_REGION` and `ANTHROPIC_AWS_WORKSPACE_ID` set:

```python
from anthropic import AnthropicAWS

client = AnthropicAWS()
client.messages.create(
    model="claude-opus-5-6",
    max_tokens=1024,
    messages=[{"role": "user", "content": "Give me three Spanish greetings."}],
)
```